So that matter A's chart is never written into matter B's folder, Claude is instructed to confirm the active matter first. With matter workspaces enabled and a matter active, the chart goes to `~/.claude/plugins/config/claude-for-legal/litigation-legal/matters/<matter-slug>/claim-charts/`; in any other case it goes to `~/.claude/plugins/config/claude-for-legal/litigation-legal/claim-charts/`. Claude then shows the user the path and adds a single line to the matter's `history.md`. These storage rules belong to the `/claim-chart` skill in the litigation-legal plugin of Anthropic's claude-for-legal repository.